**Look up, fold, store, redraw: one cycle per text fragment**

Refreshing an on-screen draft in a Python client for Claude Managed Agents (beta) repeats four steps. Fetch the current snapshot from the `previews` dictionary by the ID of the message being extended, fold in the new fragment, store the result if there is one, and join the block texts for display. The trigger is each `event_delta`, whose `event_id` supplies the key, and the folding is done by `accumulate_managed_agents_event`. Under load the server might shed deltas, leaving the draft incomplete until the buffered `agent.message` arrives.

```python
preview = accumulate_managed_agents_event(previews.get(event.event_id), event)
if preview is not None:
    previews[event.event_id] = preview
    print("".join(block.text for block in preview.content))
```